Editing the server's settings isn't the whole job for two agent identity changes in self-hosted Claude Managed Agents. Adding public keys to the key set, done with `agent_identity.published_key_files`, leaves your web host unchanged until the list goes to `export-issuer` and its files are republished. Moving the key set away from the issuer URL, done with `agent_identity.jwks_uri`, also requires handing the new URL to `export-issuer`. If the key set stays at the default `<issuer>/.well-known/jwks.json`, leave that second setting alone.